An operator notices a Managed Agents session doing unwanted work on Claude Models on Google Cloud (Anthropic managed) and wants it halted. Removing the creator's IAM role won't help, since a session that has already started keeps running regardless. What stops it is one event sent to the session on its own: `user.interrupt`. After the session shows as `idle`, the operator is free to delete it or archive it.